`session.status_idle` is the event that a Claude Managed Agents (beta) agent emits when it has nothing more to do. Python code that reads a session's event stream through the Anthropic SDK can treat it as the signal to stop. A `match event.type:` statement sorts the incoming events, and the `case` for this type ends the loop with `break`. Here `stream` is the object opened by `client.beta.sessions.events.stream(session.id)`.

```python
for event in stream:
    match event.type:
        case "agent.tool_use":
            print(f"[Using tool: {event.name}]")
        case "session.status_idle":
            print("Agent finished.")
            break
```